League, a North American company that builds consumer health experiences for health plans and providers, cut its product development cycle times in half with Claude, according to Anthropic's Claude Enterprise case study on the company. Cycle time here is measured from idea through pull request. The reduction took place in the four months after the Accelatron, a 48-hour company event that League held in March.